The `device` prefix marks Zoom's granular OAuth scopes for Zoom Phone Appliance (ZPA) endpoints. The Zoom plugin for Claude lists each name below only with an `:admin` or `:master` suffix attached, never unsuffixed:

```
device:write:zpa_os_app         upgrade ZPA firmware or app
device:read:list_zpa_versions   get ZPA version info
device:write:zpa_device         assign a device to a user or common area
device:delete:zpa_device        delete a ZPA device by vendor and MAC address
device:read:user_setting        get Zoom Phone Appliance settings by user ID
```